**Is there a quick mental picture for how tightly to direct Claude in an Agent Skill?**

*I'm onboarding new authors and want something they'll remember.*

Have them imagine Claude as a robot exploring a path, then ask what the terrain is like.

On a narrow bridge with cliffs on both sides, only one way forward is safe. The Skill should provide specific guardrails and exact instructions, which is called low freedom. Database migrations that must run in exact sequence belong here.

In an open field with no hazards, many paths lead to success. The Skill should give general direction and trust Claude to find the best route, which is called high freedom. Code reviews, where context determines the best approach, belong here.